A robotics club's firmware-update agent pulls example code from a Git server and reads forum posts written by strangers. Since the agent is only ever told to pull, the developer has labeled that server "read-only" in the architecture diagram.

The label is wrong. A Claude Managed Agents (beta) cloud environment grants network access by host, not by operation. Once a host is in `allowed_hosts`, the list of hosts a `limited` environment opens, the sandbox can send uploads to it, such as `git push` or package publishing. A prompt injection, meaning instructions hidden in text like those forum posts, could use any host the sandbox can reach to copy files out.

Keep the list to hosts the agent needs. If the agent keeps `bash`, also set that tool's `permission_policy`. The general rule is `always_ask` for a tool whose changes outside the sandbox cannot be undone.